So that a customer's IT team can set up a recurring export with no follow-up call, the request has to settle several details in writing. It states which exact fields are needed, along with their types and units. It fixes the file's format, encoding and delimiter, its naming convention, and the path in the M365 folder where it lands. It gives the cadence and the time window of each file, and it says how late or corrected records are handled. This specification is what the `custom-connector` skill of Claude for Manufacturing delivers at Tier 7 of its access ladder, the scheduled export contract.